`next_page` is the field that tells you whether a remote session transcript from the Compliance API (Claude Enterprise only) is finished. Continue requesting pages from the messages endpoint until its value is `null`. The message count is not a reliable signal, because the endpoint can close a page early once the response hits its size limit, returning fewer messages than `limit` while more remain.